**Lint rules for Claude Opus 4.6 requests (written February 2026)**

A platform team can catch configuration mistakes before a request reaches the Claude API. These rules apply to requests for Claude Opus 4.6, which Anthropic launched on February 5, 2026 as its most intelligent model for complex agentic tasks and long-horizon work.

**Rule 1, error: the request prefills an assistant message.** Prefilling means writing the start of Claude's reply yourself. Claude Opus 4.6 does not support it, so the linter blocks the request.

**Rule 2, warning: `thinking` uses `type: "enabled"` with `budget_tokens`.** This is manual thinking, deprecated for Claude Opus 4.6 at launch. The suggested fix is the setting Anthropic recommended for the model, adaptive thinking:

```json
{
  "thinking": {"type": "adaptive"}
}
```

**Rule 3, notice: `inference_geo` is present.** This parameter specifies where model inference runs. It arrived with the data residency controls on February 5, 2026. The linter reminds the author that US-only inference was introduced at 1.1x pricing and was available for models released after February 1, 2026. Claude Opus 4.6 meets that date condition; a request template copied to an older model may not.

**Rule 4, notice: `speed` is present.** This parameter controls fast mode, released on February 7, 2026 for Claude Opus 4.6 to generate output tokens up to 2.5x as fast. The linter asks for two confirmations. The account must have access, since fast mode launched as a research preview behind a waitlist, and the owner must accept its premium pricing.

Rules 1 and 2 concern compatibility with the model. Rules 3 and 4 concern optional features that raise the price of a request.